**How do I read the output of the MCP tunnel verification loop?**

Count the `Verified` lines. This is the bash or zsh script for a Claude Enterprise MCP tunnel release, using cosign 3 or later and digests from the MCP tunnel releases page:

```bash
(
  set -- \
    --certificate-identity-regexp '^https://github\.com/anthropics/(mcp-gateway|tunnel)/\.github/workflows/publish\.yml@refs/heads/main$' \
    --certificate-oidc-issuer https://token.actions.githubusercontent.com
  for REF in \
    us-docker.pkg.dev/anthropic-public-registry/charts/tunnel@<chart-digest> \
    us-docker.pkg.dev/anthropic-public-registry/images/tunnel-gateway@<gateway-digest> \
    us-docker.pkg.dev/anthropic-public-registry/images/tunnel-client@<client-digest>
  do
    cosign verify "$@" "$REF" > /dev/null &&
      cosign verify-attestation --type slsaprovenance1 "$@" "$REF" > /dev/null &&
      echo "Verified $REF" || exit 1
  done
)
```

A line prints only when an artifact passes both the signature check and the provenance check, and the loop stops at the first failure, leaving later artifacts unchecked. With three lines, deploy by those digests, copying the release to your private registry if you use one. With fewer, don't deploy the release.